**My handler catches vault 403s but missed this one**

I assumed every vault restriction in a Claude Managed Agents `limited` cloud sandbox was a 403. Then validating an `mcp_oauth` vault credential slipped past my check. Bug?

**Answer:** No, the assumption was off. Requests from a `limited` sandbox that validate an `mcp_oauth` vault credential fail with status 400, and the message opens with `Requests sent from a sandbox with restricted network access are not allowed to validate a credential.` The other vault messages do use 403: those for creating or updating a vault or vault credential, for values set in `auth`, and for a key that another organization owns. Add the 400 case to your handler, and do the validation from outside the sandbox. Managed Agents is in beta.